**Finding out whether Kemory is working**

Credentials, whether the API can be reached, and how capture and context injection are set: these are the things a user needs to see to know if Kemory is really functioning. The Kemory Plugin on the Claude marketplace, which supplies memory that persists across sessions, checks all of them with a single command, `/status`.

```
/status
```